A video editor named Kofi wants Claude to work directly with his own computer. He has read about pasting a web address into Claude's settings, but what he needs to reach lives on his machine and has no web address.

For direct system access, Claude Desktop can be connected to local MCP servers. MCP servers expose tools, prompts, and resources that Claude can use, and the two kinds differ in where they run. A local server is hosted on Kofi's own machine and requires installation and configuration on each device where he wants it. A remote MCP server is hosted on the internet, is available from any MCP client with an internet connection, and is added to Claude by URL as a Custom Connector. Because Kofi's goal is access to his own system, he should connect Claude Desktop to a local server.